**How can I tell whether "You should know" is actually checking anything?**

*I enabled it in Claude Code an hour ago and haven't seen a single note.*

"You should know", the built-in mod in Claude Code v2.1.287 or later, shows a note only when it finds something you may have missed, so silence alone tells you little. To watch the checks as they happen, set the variable `CLAUDE_CODE_YOU_SHOULD_KNOW_DEBUG=1` in your shell:

```bash
export CLAUDE_CODE_YOU_SHOULD_KNOW_DEBUG=1
```

Order matters here: set it before you start Claude Code, so launch a new session from that shell afterward. The checks are made by a side agent that rereads the conversation from time to time while Claude works through a longer task.